An on-call engineer named Kwame keeps getting paged with the message "400 from Claude API while fetching file". The alert gives no further detail, because the service logs only the HTTP status, and every page means digging by hand.

The service calls Download File (`GET /v1/files/{file_id}/content`) in the beta Files API. When that endpoint returns one of its specific errors, the identifying code sits in the response body at `error.details.error_code`. Five different codes share status 400: `claude_code_key_creator_not_member`, `cmek_key_disabled`, `cmek_key_network_blocked`, `file_not_downloadable` and `organization_on_hold`. A sixth, `file_expired`, comes with 404. The status alone cannot tell the five apart, so Kwame should log the value of `error.details.error_code` in the alert.

His handler also needs a fallback branch, since this endpoint, like any Claude API method, can return the general HTTP errors too.